**The "Set your authorization server to accept these values" card**

The **Set your authorization server to accept these values** card in the Claude Tag console shows what your server needs to verify Claude's identity tokens. To use it, click **Connect an authorization server** in **Authorization servers**, then fill in **Token endpoint** and **Issuer URL**, leaving the latter empty if your server requires the token endpoint URL as the audience. Copy the **Issuer**, **JWKS URL**, **Audience**, and **Subject prefix** rows. Finish with **Cancel**, since you register the endpoint only after configuring the server.